An explicit effort setting belongs in code that calls the Claude API, because default effort levels differ between Claude models. Effort determines how many tokens the model spends. A second constraint applies when testing levels: only those that the model accepts together with the `thinking` setting that the code sends should be included. The valid set depends on the model and on that `thinking` setting.